After one company's quarterly call, a knowledge manager must get summaries to a stock analyst, a banker and a salesperson. She asks whether a single set of bullets can go to all three.

Content Quality Rule 12 of the S&P Global plugin's tear-sheet skill (GitHub repository anthropics/financial-services) says no. Its reasoning is that the same earnings call produces different takeaways for different readers. The skill tells Claude to differentiate earnings highlights by audience and not to reuse the same bullets across tear sheet types, a tear sheet being a short company profile in Word format.

Equity research wants segment-level performance and whether results beat or missed consensus. IB (investment banking) wants margin trajectory and strategic commentary. Sales/BD wants strategic themes that create conversation angles. The manager should expect three distinct sets of highlights from the one call.